Mei builds developer tools and has an idea for changing how the Model Context Protocol (MCP) behaves. She has written up the design and hopes it can be declared finished now, with code to follow later.

Protocol changes are managed through the Specification Enhancement Proposal (SEP) process, which SEP-932 introduced (created 2025-07-08). According to SEP-932, the process ensures four things: all protocol changes undergo thorough review, community input is systematically collected, design decisions are documented for posterity, and implementation precedes finalization.

The last point affects Mei's schedule directly, since under that design the implementation has to come before a proposal is finalized. She should also expect review and community feedback along the way. SEP-932 itself is a Final, historical record, so she should check the current MCP specification and its changelog for authoritative requirements before drafting her change.